**I run a small subscription business and I'm new to Claude plugins. If I add Windsor.ai for Finance, what kinds of things can I actually ask about?**

The Windsor.ai for Finance plugin lets you ask Claude about revenue, refunds, fees and payouts, which cover the payments side. For subscriptions, you can ask about MRR, meaning monthly recurring revenue, and about churn. On the accounting side, Claude can be asked about unpaid and overdue invoices and about expenses by category. These questions go through Windsor.ai, and the plugin works with six services: Stripe, QuickBooks, PayPal, Xero, Chargebee and Braintree.